Two problems sit on a developer's desk at a lending startup. Her prototype agent cannot reach the data and tools it needs to do useful work, and she wants to avoid writing a large amount of code just to get it running. Anthropic's financial services guide to building autonomous AI agents assigns a different technology to each problem. For the first, it lists the Model Context Protocol (MCP), an open framework developed by Anthropic, whose role is providing agents with secure access to relevant data and tools. For the second, it lists the Strands Agents SDK, whose role is building and running agents with minimal code. The guide presents both among the services and solutions that support agentic development on AWS, alongside Claude and Amazon Bedrock.